**Suppose the keys endpoint and Anthropic's published fingerprint table disagree about a transparency log key. Which one wins?**

The table wins. For the Access Transparency log (beta), a signing key absent from Anthropic's published key fingerprints table is not legitimate, no matter what `GET /v1/compliance/transparency_log/keys` returns for it.

The reasoning is independence. Anthropic publishes the fingerprint of every checkpoint-signing key outside the API, so the list sits somewhere the serving path cannot alter. That gives you a separate reference for any key you hold locally, whether you saved it from an earlier `GET /keys` response or your tooling pins it. A fingerprint is the SHA-256 of the key's DER `SubjectPublicKeyInfo`, written as 64 lowercase hex digits. Compare the full value, since the eight-digit `key_hash` is a selector and not an identity.